Someone with several related pieces of work can hand them to Claude in one conversation and let Claude divide them up. The division produces threads that Claude runs in parallel, and Claude reports which items need the person's input. Anthropic's changelog of November 30, 2026 describes this workflow as part of the new Claude Projects, which is in beta on Team and Enterprise plans.